On a custom gateway set through `ANTHROPIC_BASE_URL`, the model name and description overrides `ANTHROPIC_DEFAULT_*_MODEL_NAME`/`_DESCRIPTION` have been respected by Claude Code's `/model` picker since version 2.1.118. Returning to earlier sessions improved in 2.1.118 as well. A session that brought in the current directory with `/add-dir` can now be found by `--continue` and `--resume`.